**Which self-hosting setup steps drop out on Google Cloud?**

Three steps from the usual Claude API setup for Claude Managed Agents (beta) self-hosted sandboxes are skipped on Claude Models on Google Cloud (Anthropic managed): generating an environment key, installing the `ant` CLI on the worker host, and starting the `ant` worker. In their place, you start a worker of your own making and hand it the environment ID. Keep the `ant` CLI or the SDK on your own machine, since it remains a requirement there. Your worker uses Google Cloud credentials to call the Environments Work endpoints directly.